**The replay API key and the capturing organization**

The API key for replaying a preserved-thinking capture has to come from the organization that recorded it. A dedicated key or workspace within that organization is ideal. Preserved thinking is the Claude API check that binds thinking blocks to their conversation on models such as Claude Fable 5.2 and Claude Haiku 5.5. When another organization's key resends the capture, the API does not diagnose it, and the run reveals nothing about the harness, meaning the application code that built those requests.